**Q: Market cap, EV and stock price are financial numbers, so I assume the S&P Global tear-sheet skill puts them in a small gridded table in the header?**

It does not. The `tear-sheet` skill in the S&P Global plugin, part of Anthropic's anthropics/financial-services repository, reserves bordered tables for financial data only, and it says not to use one for the header's key-value block. Key header metrics such as market cap, EV (enterprise value) and stock price are displayed as inline key-value pairs: a bold label followed by a regular-weight value on the same line. Those pairs sit in the borderless two-column layout beneath the company banner, not in a separate bordered table.